**Two tool settings to grep for before adopting Sonnet 5.5?**

*Our Claude Sonnet 5 agent forces a tool call on some turns and also consults a second model through the advisor tool. Do both survive the upgrade?*

Each one could break on Claude Sonnet 5.5, according to its launch on September 28, 2026.

Forced tool use was the first. A request with `tool_choice` of type `any` or type `tool` returned a 400 error, so search for both values.

The advisor model was the second. The advisor tool rejected three models as advisors: Claude Opus 4.8, Claude Opus 4.7, and Claude Sonnet 5. If your configuration names one of those, it needs a different advisor once the request runs on Claude Sonnet 5.5.